Workload Identity Federation is not a complete security solution for Claude API access when used alone. Its short-lived tokens reduce the harm a leak can cause, yet the strength of the whole arrangement is capped by the upstream identity provider (IdP) that signs the workload's JWT. For defense in depth, pair it with controls the IdP already supports. Conditional access, workload identity binding and audit logging are three such controls.